**Handshake trouble or routing trouble?**

A `421` or a redirect in a Claude Enterprise MCP tunnel is covered by the proxy errors, which concern routing from the proxy to your MCP server. A broken TLS handshake between Anthropic and the proxy is checked one step earlier, and the `mcp-proxy` log reports it as `refused inner TLS handshake` or `tls handshake failed`. Total silence about the request in both the `tunnel-client` and `mcp-proxy` logs calls for checking the organization, the certificate, and the route. On research preview tunnels, this applies only from release 3.0.0.